# Review: draft orientation notes on the MCP Governance Working Group

A contributor wrote short notes about the Model Context Protocol (MCP) Governance Working Group (WG). The review comments follow each quoted line.

> "Sarah Novotny is the permanent Lead."

Change this. Sarah Novotny (Independent, contract Anthropic; @sarahnovotny on GitHub) is the Interim Lead. The term cannot exceed one year from the date the charter was approved, as recorded in its Changelog. The notes should also name the sponsor, David Soria Parra (@dsp-ant).

> "The WG votes and then edits the Governance document."

The WG's part ends earlier than that. It reaches consensus to recommend an amendment, a Lead Maintainer proposes the change, and the amendment procedure takes over from there.

> "When the WG raises a community concern, Core Maintainers must act on it."

This overstates the role. The WG surfaces concerns by consensus, and what it passes to Core Maintainers is advisory and non-binding.

> "A mentorship practice doc needs Core Maintainer sign-off."

Here the notes understate the group's authority. Onboarding and mentorship culture and practice docs are decided autonomously by WG consensus.

> "The monthly meeting is skipped if nothing is on the agenda."

Reverse this. The monthly working session keeps its standing slot even with no agenda. The charter's remedy for inactivity is different: if three sessions in a row attract neither attendees nor agenda items, the Leads go to the Core Maintainers and propose either a reduced cadence or retirement of the group.